**When a host fetches an MCP skill's SKILL.md**

The `SKILL.md` of a skill served over the Model Context Protocol (MCP) is retrieved only once the model asks to load it. At that point the host application issues `resources/read` against the server the skill came from; a verified copy already in the host's cache makes the fetch unnecessary. Skills stored locally are simply read from disk. The trigger in both cases is the model's call to `read_skill`, the loading tool in the illustrative host design of SEP-2640, the MCP Skills Extension created 2026-04-23, which dispatches on origin.